**Do my PHP `MessageParam::with()` calls survive the move to Claude API version 2026-10-21?**

*We build every chat message with `MessageParam::with()`. Is that method going away?*

It stays. In the PHP SDK for API version `2026-10-21`, both `MessageParam::with()` and `BetaMessageParam::with()` still exist, and each returns an object of the class that matches the `role` you pass. Calls that use named arguments keep working untouched. Positional calls need an edit, because `role` is now the first parameter. Either swap `content` and `role`, or call `with()` on the class for the role, which has no `role` parameter:

```php
// Before
MessageParam::with('Hello, Claude', 'user');

// After
UserMessageParam::with('Hello, Claude');
```